# Code review: a curl script for Get Tunnel Certificate (Claude Tunnels API, research preview)

A pull request adds a shell command that should retrieve one tunnel certificate from the Claude API:

```bash
curl https://api.anthropic.com/v1/tunnels/$CERTIFICATE_ID/certificates/$TUNNEL_ID \
    -H 'anthropic-version: 2026-10-21' \
    -H "Authorization: Bearer $ANTHROPIC_API_KEY"
```

**Comment 1: the IDs are swapped.** Get Tunnel Certificate has two string path parameters. The segment after `/tunnels/` is `tunnel_id`, whose values look like `tnl_...`. The segment after `/certificates/` is `certificate_id`, whose values look like `tcrt_...`. The prefixes make a swap easy to spot in an expanded URL.

**Comment 2: the beta header is missing.** The author replied that `anthropic-beta` is marked optional for this endpoint. That is true of all three headers it lists: `anthropic-version` (a string), `anthropic-beta` (an array of `AnthropicBeta` values) and `anthropic-workspace-id` (a string). The Tunnels API as a whole, however, requires `anthropic-beta: mcp-tunnels-2026-06-22`, so the header has to be sent despite that label.

**Comment 3: the workspace header can stay out.** `anthropic-workspace-id` is optional, and leaving it off here is fine.

**Comment 4: flag the preview status.** A note above the command should say that the Tunnels API is in research preview and may change without a deprecation period.

The corrected command:

```bash
curl https://api.anthropic.com/v1/tunnels/$TUNNEL_ID/certificates/$CERTIFICATE_ID \
    -H 'anthropic-version: 2026-10-21' \
    -H 'anthropic-beta: mcp-tunnels-2026-06-22' \
    -H "Authorization: Bearer $ANTHROPIC_API_KEY"
```